**The `claude-api` skill and Managed Agents sessions**

The `claude-api` skill in Claude Code was changed in version 2.1.300, dated October 14, 2026, in how it treats Managed Agents sessions. It leaves them in place. The exception is a request from you: if you ask for a session to be archived or deleted, the leave-in-place behavior does not apply.